**`tenantId` when `sensitivityLabels` is set**

`tenantId` holds the Microsoft Entra directory (tenant) ID on a `microsoft365` entry of `managedMcpServers` in Claude Desktop on 3P (third-party). When the entry uses `sensitivityLabels` to block content with given Purview labels, `tenantId` must be the tenant's GUID. Any other Microsoft 365 entries that can reach the same tenant should receive that GUID and the same label list, or be removed.